**Limiting what shell commands can reach**

Oskar administers a university lab's shared workstations. His students use Claude Code, and he has already written settings entries that approve or refuse particular tool calls. He also wants the operating system itself to confine which files and network destinations shell commands can touch.

The Claude Code feature for that is sandboxing: OS-level filesystem and network isolation for the Bash tool, the tool through which Claude runs shell commands.

The entries Oskar already wrote are permission rules, which allow, ask about, or deny a tool invocation based on the tool name and argument pattern. Sandboxing is a separate layer from those rules. Rules decide how a call is approved, while sandboxing provides isolation at the level of the operating system. Oskar should keep its scope in mind: the isolation is defined for the Bash tool.